Can the bash tool or the web fetch tool be switched from buffered to fine-grained input streaming with a tool property? In the Claude API they cannot, because that per-tool choice exists only for tools you define yourself, and neither Anthropic's client tools nor its server tools accept it. On a custom tool, the choice is a boolean: fine-grained streaming when `true`, standard buffered streaming when `false`. The property is named `eager_input_streaming`, and a user-defined tool that should stay buffered can state so explicitly:

```json
"eager_input_streaming": false
```